**Q: Which parts of a request are worth caching?**

Three kinds of content get particular value from prompt caching in the Claude API, the feature that stores repeated content so that later requests read it back instead of processing it again.

Large system prompts are the first, for example a coding assistant prompt that runs to 6K tokens. Complex tool schemas are the second, such as detailed definitions for several tools that go out with every call. The third is message content that you repeat from one request to the next.

In each case the content must be identical between requests, since caching brings no benefit otherwise. A long system prompt that never changes is a strong candidate, while one rewritten on every call is not.